**Budgeting question: roughly what would 1,000 images cost to run through Claude?**

Multiply the visual tokens, the 28×28-pixel patches that make up each image, by the model's per-token input price. A 1000x1000 px image is 1,296 tokens on either resolution tier, so price alone separates the first two estimates:

| Model | Input price per million tokens | Image size | 1,000 images |
| --- | --- | --- | --- |
| Claude Haiku 4.5 (standard tier) | $1 USD | 1000x1000 px | about $1.30 USD |
| Claude Opus 5.6 (high-resolution tier) | $4 USD | 1000x1000 px | about $5.18 USD |
| Claude Opus 5.6 (high-resolution tier) | $4 USD | 3840x2160 px | about $19.14 USD |

In the last row, each image is downsized to 2576x1449 px and costs 4,784 tokens.